**Q: An agent vendor offers us a monitoring dashboard in their console. That covers the visibility requirement in Anthropic's CISO guide, doesn't it?**

No. In "Zero risk isn't the job: a CISO's guide to agentic AI," Anthropic Deputy CISO Jason Clinton asks that the vendor deliver agent telemetry "as a stream you can point somewhere, not a dashboard you have to visit." The requirement is that telemetry goes to your SIEM (security information and event management system, where you already investigate things) over OpenTelemetry. Once it is there, agent actions have to be distinguishable from user actions. A vendor dashboard alone fails because the data stays outside the place where your investigations happen. Clinton states this as something any agent environment should be able to meet, one of seven requirements in his guide.